**Is "please summarize" just another chat turn?**

*First week with the Claude API. I heard it can condense a long conversation. Do I append a user message asking for a summary, or is there a switch?*

There is a switch, and the feature is called on-demand compaction (beta). The request that produces the summary stands apart from the conversation's turns, so you don't need to add a message asking for one. Send the history in its current state, include the `compact-2026-09-04` beta header, and add this field to the request body:

```json
"compaction": {"type": "summarize"}
```

The API takes all of the messages in that request and summarizes them once. What comes back is a `compaction` block, holding the summary text and a signature, which replaces those messages in later requests.